**Locating the KMS key, region and IAM role of a listed key**

To read which AWS KMS key, region and IAM role an external key config refers to, look one level inside the key object that the Claude API returns. In the sample response, the KMS key ARN is in `kms_arn`, `us-east-1` is in `region`, and `arn:aws:iam::111122223333:role/anthropic-cmek` is in `role_arn`, alongside `type: "aws"`. All four sit in `provider_config`, a field of the AWS external key in the example output of the beta List External Keys endpoint (`GET /v1/organizations/external_keys`).